**Our team keeps drifting off brand voice. A colleague said Anthropic's open-source marketing plugin handles that. True?**

Your colleague is right. Enforcing brand voice is one of the listed jobs of the marketing plugin in the anthropics/knowledge-work-plugins repository. It also drafts content, plans campaigns, briefs on competitors and reports on performance across channels. The plugin lists connectors, which link Claude to outside tools through MCP servers, for Slack, Canva, Figma, HubSpot, Amplitude, Notion, Ahrefs, SimilarWeb and Klaviyo. Anthropic describes these plugins as generic starting points that become much more useful once customized for how your company works.